**Is `skill` in Claude-land just another word for a script that Claude runs?**

A script can be part of one, but it is optional. An Agent Skill is a reusable, filesystem-based module that extends what Claude can do. Every Skill packages instructions and metadata. Resources such as scripts and templates are extras that you add when the task calls for them, so a Skill containing no script at all is still a Skill.

Invocation also differs from a typical script. On a model that supports Agent Skills, such as `claude-opus-5-5` or `claude-sonnet-5-5`, Claude uses an available Skill automatically when it is relevant to the request.